**Getting started with Anthropic's Swift package**

Anthropic's Swift package for Apple's Foundation Models framework, announced June 8, 2026, is set up in three steps. A developer adds the package to the project, signs in with an Anthropic API key, and passes typed outputs from Apple's on-device pass into a Claude request. The on-device pass is the step in which Apple's on-device models produce typed Swift values.